`std::io::stdout().flush()?` is the last step of the pattern for displaying streamed text with the Claude API Rust SDK. The pattern has three parts: import `std::io::Write`, print each text delta (an incremental piece of Claude's output) with `print!("{text}")`, and flush standard output after each print so that the text shows as it arrives.

```rust
use std::io::Write;

let mut stream = client.messages().create_stream(params).accumulate().await?;
while let Some(event) = stream.try_next().await? {
    if let Some(text) = event.text_delta() {
        print!("{text}");
        std::io::stdout().flush()?;
    }
}
```